**Q: Once the Zoom plugin's scope-checking middleware lets a request through, my route handler can read the scopes off the request without looking them up again, yes?**

Yes. In the Authorization Patterns reference of the Zoom plugin for Claude, the example `requireScopes` Express middleware checks that the token has every scope, or named OAuth permission, that the route requires. When all of them are present, it attaches two properties to the request for downstream use and then calls `next()`:

```javascript
req.zoomToken = tokenInfo;
req.zoomScopes = tokenScopes;
next();
```

`req.zoomToken` holds the token info that the middleware looked up, and `req.zoomScopes` holds the list of scopes split from the token's `scope` string. A request with missing scopes never reaches these lines, because the middleware returns a 403 first.